Workload Identity Federation for `ant apply` (the Claude CLI's resource sync command) in GitHub Actions takes two permissions, four environment variables and a token step placed before the apply. `id-token: write` requests the identity token, and `contents: write` pushes the lockfile.

```yaml
permissions:
  id-token: write
  contents: write
env:
  ANTHROPIC_FEDERATION_RULE_ID: fdrl_...
  ANTHROPIC_ORGANIZATION_ID: 00000000-0000-0000-0000-000000000000
  ANTHROPIC_SERVICE_ACCOUNT_ID: svac_...
  ANTHROPIC_IDENTITY_TOKEN_FILE: /tmp/gha-jwt
steps:
  - name: Fetch GitHub OIDC token
    run: |
      curl -fsS -H "Authorization: Bearer $ACTIONS_ID_TOKEN_REQUEST_TOKEN" \
        "$ACTIONS_ID_TOKEN_REQUEST_URL&audience=https://api.anthropic.com" \
        | jq -r .value > "$ANTHROPIC_IDENTITY_TOKEN_FILE"
```